**OpenTelemetry additions in Claude Code 2.1.214**

`message.uuid`, `client_request_id` and `tool_source` are attributes that Claude Code 2.1.214 added to its OpenTelemetry log events. They serve message-level correlation and tool provenance, meaning where a tool came from. The same release introduced `CLAUDE_CODE_OTEL_CONTENT_MAX_LENGTH`, which configures the truncation limit on OpenTelemetry content attributes. That limit is 60 KB unless it is configured otherwise.